Claude Code keeps suggesting pnpm commands in a project where Mei, a QA engineer, expected npm. She suspects an instruction written down somewhere is behind it, but she isn't sure which standing notes Claude is working from.

The `/memory` command shows what memory Claude is using. In Claude Code, that memory comes from `CLAUDE.md` files, plain markdown instructions that Claude merges from broad to specific: `~/.claude/CLAUDE.md` applies to every project on her machine, `<repo-root>/CLAUDE.md` applies to this project, and `<subdir>/CLAUDE.md` is loaded on demand when Claude reads files in that subdirectory. Mei types this in her session:

```text
/memory
```

From there she can look for a line such as "I use pnpm, not npm," and she can edit the file directly through `/memory` if the rule is stale.